**A benchmark lists "time to first token" for Claude. Is that how long the whole response takes, and is a bigger number better?**

Neither. Time to first token, usually shortened to TTFT, is a performance metric that covers only the start of a response. The clock begins when the language model receives the prompt and stops when it generates the first token of its output, a token being the smallest unit of text that the model works with. Smaller is better: a low TTFT means that the model begins producing its response sooner. The more general term is latency, which is the delay between submitting a prompt and receiving the generated output.